Chidi's recipe-development tool has Claude consult another model for advice. He wants compact advice, but he worries that a length limit would simply chop off answers from a model that never knew about it.

With the advisor tool (`advisor_20260301`) in the beta Messages API, setting `max_tokens` does more than cut. The API also passes the advisor its remaining-token budget, so the advisor shapes its output toward the cap. When the field is omitted, the advisor model's default output cap applies and the API passes no budget. `MODEL_ID` is a placeholder for a real model ID.

```json
{"type": "advisor_20260301", "name": "advisor", "model": "MODEL_ID", "max_tokens": 1500}
```

The cap covers thinking plus text per call and has a minimum of 1024. The advisor can still reach it, in which case the result block carries `stop_reason='max_tokens'`.